**Q: Quick check on Anthropic's Operations plugin: Google Calendar and Slack are the included ones for scheduling and messaging, yes?**

Yes. In the Operations plugin from Anthropic's knowledge-work-plugins repository, Google Calendar is the included server for the calendar category and Slack is the included server for the chat category. Plugin files refer to these categories with the placeholders `~~calendar` and `~~chat`, each standing for whatever tool the user connects. Each category also names one alternative: Microsoft 365 for `~~calendar` and Microsoft Teams for `~~chat`. Because the plugin describes workflows by category, any MCP server (a connector to a tool) in the calendar or chat category works in place of the included one.